Amara spent the morning using the Claude web app to summarize research papers. When she opened Claude Code after lunch to refactor her analysis scripts, she was surprised to see a warning that she was nearing her limit, since she had barely used the terminal that day.

On Pro, Max, and Ultra plans, usage limits are shared between Claude and Claude Code. Everything she does in either tool counts against the same limits, so her morning of summarizing reduced what was left for coding. Warning messages like the one she saw appear as a user gets close to any limit.

To check how much of her plan allocation remains, she can run this command inside Claude Code:

```
/status
```

Checking it before a large task tells her where she stands.